**We already run Redis at work, and I'd love to keep my agent's conversation transcripts there. How do I hook that up with the Claude Agent SDK for TypeScript?**

Copy the reference `RedisSessionStore` from `examples/session-stores/redis` into your project and install `ioredis`, the client it is built on. The constructor takes a `client` and a key `prefix`, and the resulting store goes into the `sessionStore` option of `query()`:

```typescript
import Redis from 'ioredis'
import { query } from '@anthropic-ai/claude-agent-sdk'
import { RedisSessionStore } from './RedisSessionStore.js'

const store = new RedisSessionStore({
  client: new Redis({ host: 'localhost', port: 6379 }),
  prefix: 'transcripts',
})

for await (const message of query({
  prompt: 'Hello!',
  options: { sessionStore: store },
})) {
  // ...
}
```

The adapter is neither published to npm nor maintained as production code. Set `maxmemory-policy noeviction` or use a dedicated DB, because eviction silently drops session data.